A tester at a pet supply retailer tries to break the back-office assistant by typing a product code from memory and asking it to rewrite the description without looking the product up. What stops the edit? In the merchant agent from anthropics/commerce-agents, the gates in `merchant_agent/gates.py` check where each id came from.

Staging, the step that records a proposed change without touching the live store, accepts only listing and campaign ids that tools returned in the current session. A content edit has a further condition: it also needs a `get_listing` read. The description rewrite therefore requires both a tool-returned id and that read.

The later steps are checked in the same way. `apply_change` and `discard_change` accept only change ids that staging or `get_pending_changes` returned, so a change id that the tester makes up is not accepted.